**Q: Someone told me Anthropic found developers hand off about 60% of their tasks entirely to AI. True?**

No, that mixes up two figures. Research from Anthropic's Societal Impacts team found that developers used AI in roughly 60% of their work. The share they could hand off entirely was much smaller: developers reported being able to "fully delegate" only 0-20% of tasks. Anthropic cited both numbers in its January 21, 2026 article, "Eight trends defining how software gets built in 2026." The 60% figure describes how much work involved AI at all, and the 0-20% range is what developers themselves reported about full delegation. Anthropic used the two together to show that working with AI depends on active collaboration.